**Q: Are all the turns of a Managed Agents session children of the span that created the session?**

No. When a request starts a turn (the agent's work on a session thread for one trigger), the Claude API makes that request's OpenTelemetry span the parent of the `anthropic.session.turn` span:

- Creating a session with `initial_events`: the `anthropic.sessions.create` span for that request.
- Sending an event, such as a `user.message`: the `anthropic.sessions.events.send` span for that request. If the turn reads several messages, the parent is the span for the first message's request.
- Raising or removing the session budget: the `anthropic.sessions.update` span for that request.

A turn started by a message sent later sits under that message's send span.